**Q: We picked `grpc` for telemetry in Claude Desktop on third-party (3P). Will chats in the Claude tab really use gRPC on every machine? We have a mix of Windows and other platforms, and some sit behind a proxy.**

Not on every machine. With `otlpProtocol` set to `grpc`, sessions in the Claude tab export over `http/protobuf` instead on Windows. On other platforms, they switch to `http/protobuf` whenever the Claude Code engine is given an HTTP proxy. That proxy can come from the operating system's proxy settings, a pinned proxy, or `HTTPS_PROXY`/`HTTP_PROXY` in a Claude Code settings file.

Outside those cases, Claude tab sessions use the protocol as configured. The switch changes only the protocol, so these sessions still send to the same `otlpEndpoint`.